An organization that has signed Anthropic's Business Associate Agreement (BAA) and wants Claude Fable 5 within that coverage picks its route by workload. Applications go through the HIPAA-ready API. Conversations go through Chat on a HIPAA-ready Claude Enterprise plan. Claude Code (local mode) and Cowork (local mode) also qualify on such a plan, but only when both have the HIPAA configuration applied and zero data retention is off for Claude Code. These are the three BAA-covered paths to Covered Models, the models that require 30-day data retention.